**Q:** We're pulling screen share out of Zoom RTMS and I'm not sure whether to ask for still images or a video codec. What decides it?

**A:** The frame rate decides it. In the `MEDIA_PAYLOAD_TYPE` enum, as documented in the RTMS data types reference of the Zoom plugin for Claude (anthropics/knowledge-work-plugins), three entries apply to video and screen share:

- 5 `JPG`: for when fps <= 5
- 6 `PNG`: for when fps <= 5
- 7 `H264`: for when fps > 5

Exactly 5 frames per second still falls on the image side, so either `JPG` or `PNG` fits there. Anything faster than 5 fps calls for `H264`. The same rule covers both participant video and screen share.